**Operating the Claude apps gateway and self-hosted runners: what 2.1.318 brought**

Platform teams that run infrastructure for Claude Code often look after both the Claude apps gateway and self-hosted runners. Claude Code 2.1.318, dated November 4, 2026, included changes to each.

On the Claude apps gateway, `mantle` upstreams gained `assume_role`. The release named two uses for it. One was using a role that lives in another AWS account. The other was per-developer AWS cost attribution.

The gateway's log hints about `listen.trusted_proxies` were also rewritten. They began saying that the list should hold only a proxy that adds the connecting address to the `X-Forwarded-For` header itself. An operator reviewing the setting can ask that question of every entry, and a proxy that does not add the address does not belong on the list.

For self-hosted runners, the orchestrator's spawn-runner hook received a new environment variable, `CLAUDE_RUNNER_SPAWN_REASON`. Its value explains why Anthropic sent the request. The release gave `runner_lost` and `resumed` as examples, so a hook should not treat those two as the complete set. When Anthropic sends no reason, the variable is unset.

The runner also started warning at startup about two malformed uses of `--release-idle-session-min`. The two cases have different outcomes, and neither outcome changed. A flag given as the final argument with no value continues to be ignored. A flag whose value consists only of spaces continues to be read as `0`.